To find out during a conversation which apps Claude can be linked to, start from the chat menu, which opens either by typing "/" or by clicking "+" at the lower left. The path continues with a hover over "Connectors," then "Manage connectors," and ends with a second "+" button, the one beside Connectors. What appears is the Connectors Directory, shown in a modal where the entries are grouped by category and the full list can be scrolled.